Sixty seconds is the default time that the MCP Apps SDK waits after an MCP App sends Claude a message. Once the SDK gives up, the pending promise is rejected, yet the message may still be with Claude. Reporting "not sent" to the user could be false, so the app's rendered UI, called a view, should avoid that claim and can say that the request couldn't be confirmed. The promise in question is the one returned by `app.sendMessage`.